Version 2.1.323 or later of Claude Code is what Anthropic's November 12, 2026 changelog entry asks for before a user can have Claude make tool calls through JavaScript that it writes. On such a version, the user runs `claude` with this setting in place:

```
CLAUDE_CODE_EXPERIMENTAL_CODE_MODE=1
```

The version and the setting are not the only conditions, since further requirements appear in the feature's docs. Together, these steps opt the user in to the experimental feature named Code Mode.